# Porting guide: plugin paths in the Python and TypeScript Agent SDKs

Both languages of the Claude Agent SDK load a Claude Code plugin from an entry with a `type` of `"local"` and a `path`. The surrounding code differs, most visibly when the plugin is stored relative to the script file.

The Python version starts from `__file__` and converts the resulting `Path` to a string:

```python
from pathlib import Path
from claude_agent_sdk import ClaudeAgentOptions

plugin_path = Path(__file__).parent / "plugins" / "my-plugin"
options = ClaudeAgentOptions(plugins=[{"type": "local", "path": str(plugin_path)}])
```

The TypeScript version starts from `import.meta.url`. It builds a `URL` for the plugin folder and turns it into a file system path with `fileURLToPath`, which comes from `node:url`. Here the ported program also runs the plugin's `greet` skill:

```typescript
import { query } from "@anthropic-ai/claude-agent-sdk";
import { fileURLToPath } from "node:url";

const pluginPath = fileURLToPath(new URL("./plugins/my-plugin", import.meta.url));

for await (const message of query({
  prompt: "/my-plugin:greet",
  options: { plugins: [{ type: "local", path: pluginPath }] }
})) {
  if (message.type === "assistant") console.log(message.message.content);
}
```

When moving from Python to TypeScript, change these points:

- The package `claude_agent_sdk` becomes `@anthropic-ai/claude-agent-sdk`.
- The keyword arguments `prompt=` and `options=` become properties of one object passed to `query()`, and `ClaudeAgentOptions(...)` becomes a plain `options` object.
- `async for` becomes `for await`.
- The check `isinstance(message, AssistantMessage)` becomes `message.type === "assistant"`.
- Reply content moves from `message.content` to `message.message.content`.

The prompt `/my-plugin:greet` is identical in both languages. If the plugin's location should follow the `cwd` option instead of the script, a relative path such as `./my-plugin` does that in either SDK.